**LegalZoom connector for Claude: how many tools, and what are they called?**

Eight. The Claude marketplace listing names them as follows:

```
check-attorney-consultation-entitlements
get_consultation_topics
get_valid_locations
get_attorney_availability
request_attorney_review
attach_document_to_attorney_review
prepare_document_upload
add-bap-to-cart
```

The naming is not uniform. Two tools, `check-attorney-consultation-entitlements` and `add-bap-to-cart`, separate their words with hyphens, while the other six use underscores. Judging by their names, most of the LegalZoom tools deal with attorney consultations and reviews: checking entitlements, looking up topics, locations and availability, requesting a review, and preparing and attaching documents.